**`external_user_details` in Update User Profile**

`external_user_details` is an optional body parameter of the Claude API's beta Update User Profile endpoint, `POST /v1/user_profiles/{user_profile_id}`. It holds details about the entity that the profile represents, as the platform states them. Each field sent replaces the stored value, and an omitted field stays unchanged. Once a value is set it cannot be cleared, and `null` is rejected. The parameter is not accepted under the legacy beta headers `user-profiles-2026-03-24` and `user-profiles-2026-08-18`.

```json
{
  "external_user_details": {
    "account_status": "suspended"
  }
}
```